**Q: Coming from the Java SDK, I expected `PermissionDeniedException` and `InternalServerException` in the Anthropic C# SDK. What are they called over here?**

C# names those two `AnthropicForbiddenException` (403) and `Anthropic5xxException` (any status of 500 or above). The remaining Claude API errors map as follows: 400 is `AnthropicBadRequestException`, 401 is `AnthropicUnauthorizedException`, 404 is `AnthropicNotFoundException`, 422 is `AnthropicUnprocessableEntityException`, and 429 is `AnthropicRateLimitException`. A network failure raises `AnthropicIOException`, and the base class is `AnthropicApiException`.

There is also an intermediate class: every 4xx exception in C# inherits from `Anthropic4xxException`. That includes the 429 class, so place a `catch (AnthropicRateLimitException)` clause ahead of `catch (Anthropic4xxException)` if you back off on rate limits but treat other 4xx responses as non-retryable.